**Finding the download setting inside Claude Desktop**

To adjust from within Claude Desktop which files can be downloaded from SSH hosts and WSL Code sessions, open the in-app configuration window and look under **Code surface**. The entry is listed there while Code is enabled, starting with Claude Desktop 5.11492.0. That version is later than 5.1231.0, the first one that reads the setting. Users can edit what they find there themselves. The entry is the `remoteFileDownloads` key.